**Q: We're rolling out Claude Desktop and my manager asked whether IT can decide if staff make their own skills. Can we?**

You can, through the managed configuration key `skillCreationEnabled`. It is a boolean labeled "Allow user-created skills", and it first appeared in Claude Desktop v1.25927.0, released on 2026-08-04.

If you push settings through MDM as a plist or registry value, use the name `skillCreationEnabled` directly. If you use a local configuration file or bootstrap remote configuration, the key keeps its name but goes inside the `workspace` object:

```json
{
  "workspace": {
    "skillCreationEnabled": "<boolean>"
  }
}
```